Before trying `claude-sonnet-5-6` on card messages, a florist's developer reviews the two places where her OpenAI Python SDK service touches raw headers. One attaches the credential to outgoing calls. The other reads the server's hint about when to try again. She plans to rewrite both.

Neither rewrite is necessary. OpenAI SDK compatibility, the layer through which an official OpenAI SDK reaches the Claude API, fully supports both `authorization` and `retry-after`. What changes is configuration: the base URL becomes `https://api.anthropic.com/v1/`, the OpenAI key is replaced with a Developer API key from the Claude Console, and the model name becomes a Claude one. If that key is a personal or service account key scoped to the organization, every request also needs the `anthropic-workspace-id` header, which can be set as a default header on the client. The layer is intended primarily for evaluation.